Early in an incident the facts are incomplete, and the advice is to begin writing anyway and revise as new information arrives. Updates should stick to what is known, what has been done and what comes next, leaving speculation out. When the postmortem is written, it should examine systems and processes instead of individuals, so that it stays blameless. These are the three tips offered by the incident-response skill, which is part of the Engineering plugin in Anthropic's anthropics/knowledge-work-plugins repository.